Adaptive thinking is the right mode for Claude Sonnet 5.5 when a request includes no tools and needs a few steps of reasoning, such as totaling figures into a JSON answer. The alternative, `thinking: {"type": "between_tools"}`, removes up-front thinking, and in a request without tools that means the model answers immediately. Accuracy on these tasks is lower as a result. Adding "Think the problem through before you answer." to the system prompt changes nothing under `between_tools` in such a request; that line is meant for use with adaptive thinking.